**Q: I found a list of Claude model names in an old blog post. Can I rely on it to know what I can use in Claude Code?**

Don't rely on it. Exact model names, versions, and availability change over time, so an old list may not match what you have. Ask Claude Code directly instead:

```
/model
```

You can run `/model` at any time, and it does three jobs: it shows which model you are currently using, lists the models available to your account, and lets you switch between them. For your own account, `/model` is always the source of truth.